A Claude API key is the credential that enables access to the Claude API, and it works as a digital key to the Claude Console account it belongs to. It resembles a credit card number: anyone who obtains and uses it runs up charges on the owner's behalf. One of the most frequent causes of leaks is accidental exposure, as when a developer commits a plaintext key to a public GitHub repository or enters it into a third-party tool. Either mistake can lead to unauthorized access and abuse of the account.